`Skill(anthropic-skills:<name>)` and `Skill(skill:<name>)` are two patterns for deny rules that block skills in Claude Code, and version 2.1.283 changed what each one matches.

```
Skill(anthropic-skills:<name>)
Skill(skill:<name>)
```

The first pattern also blocks the named skill when Claude Desktop delivers it as a plugin. The second was changed to match the skill's alias and display name.